**The Python examples for Anthropic organization webhooks never set a beta header. Has the feature left beta?**

It's still in beta on the Claude API; the SDK adds the header for you. Every request that manages organization webhook endpoints has to carry:

```
anthropic-beta: webhooks-2026-10-07
```

The SDK and the CLI both send it automatically. That's why a Python call such as this one shows no header, and `client.beta.organization.webhooks.create()` behaves the same way:

```python
client = anthropic.Anthropic()

endpoints = client.beta.organization.webhooks.list()
```

When you call `/v1/organizations/webhooks` through your own HTTP code instead, set the header yourself on each request, whether it lists, gets, creates, updates, or deletes an endpoint, or replaces a signing secret.